**Q: This customer already has a user profile with us. For EFS, do I create a fresh one through the API, and what should I save afterward?**

Use the profile they have. In Enterprise Frontier Safeguards (EFS) onboarding, you create a user profile only if the customer has none. For an existing one, send the request that marks it as eligible, which is the same request used for zero data retention (ZDR).

Customers who don't have a profile yet can be handled with a create call followed by a mark, or with one request that does both. Either way, store the user profile ID with your customer record. You need it to check approval at `GET /v1/user_profiles/{id}` and later in the `anthropic-user-profile-id` header.